**Forum thread: "Old caching call crashes, and will caching even help my batch?"**

**Question.** I translate product listings with Claude in Python. Each request starts with the same long glossary. A blog post gave me this line:

```python
client.beta.prompt_caching.messages.create(**params)
```

It fails with `AttributeError: 'Beta' object has no attribute 'prompt_caching'`. I also plan to move the work to the Message Batches API. Is caching worth keeping?

**Accepted answer.** The blog post is out of date. That error typically comes from an old example or from upgrading the SDK. Prompt caching no longer sits behind a beta prefix in the Python SDK (the TypeScript SDK is the same), so use the regular Messages method:

```python
client.messages.create(**params)
```

Caching does work with batches, and your glossary is a good shared prefix, meaning an opening that is identical across requests. The cheapest approach uses the 1-hour cache. Group the listings that share the glossary, then send a batch of just one of them with a 1-hour cache block, which writes the glossary to the cache. Monitor that job, because you need to know when it completes, and send all the other listings immediately afterward.

**Follow-up.** Why one hour instead of the default five minutes?

**Reply.** It is common for batch requests to take anywhere from 5 minutes to 1 hour, so the longer lifetime typically serves a batch better. Budget for some misses anyway. Batch processing is asynchronous, requests may run at the same time and in any order, and cache hits are therefore best-effort.